If you defined an outcome for a Claude Managed Agents (beta) session and no evaluation has begun, look for a run that has not ended. An open workflow run, meaning an unfinished execution of an agent-written program that runs many agents, holds evaluation back in both its running and its idle state. The opportunity comes afterward: the turn where the agent reads that run's result is able to trigger the outcome evaluation.